When a build fails, a Claude Code user can have the failure analyzed, and the same user can monitor GitHub Actions workflows and manage releases. Creating or updating an issue or a pull request is covered as well, along with AI-assisted code review. The Claude marketplace names all of these among the key capabilities of the GitHub plugin for Claude Code.